Three fields come back when a Claude Tag Bundle (a named set of access) is detached from a Slack channel or workspace, yet they hold only two distinct values. The removed attachment's `btgt_` ID appears twice, under `bundle_target_id` and under `id`. The remaining field, `type`, labels the object:

```json
{
  "type": "bundle_target_deleted",
  "bundle_target_id": "btgt_011CZkZpBv9yQd6wKhAr8MnU1CZkZwPd5fSj8tMxUr3ZcH",
  "id": "btgt_011CZkZpBv9yQd6wKhAr8MnU1CZkZwPd5fSj8tMxUr3ZcH"
}
```

This is the `bundle_target_deleted` response of the Claude Tag API, which is in beta and open only to Claude Enterprise organizations.